A cloud engineer named Yusuf copied a teammate's command for reporting a conclusion on messages Anthropic flagged. It points at `api.anthropic.com` with a bearer token, but his company uses Claude through AWS, and his shell holds AWS credentials.

On Claude Platform on AWS, the beta Respond to Review Case endpoint has its own host and authentication. The curl request uses `--aws-sigv4` and `--user` with his AWS keys, plus headers for the session token and workspace ID:

```bash
curl https://aws-external-anthropic.$AWS_REGION.api.aws/v1/compliance/review/cases/$CASE_ID/respond \
    -H 'Content-Type: application/json' \
    -H 'anthropic-version: 2026-10-21' \
    --aws-sigv4 "aws:amz:$AWS_REGION:aws-external-anthropic" \
    --user "$AWS_ACCESS_KEY_ID:$AWS_SECRET_ACCESS_KEY" \
    -H "x-amz-security-token: $AWS_SESSION_TOKEN" \
    -H "anthropic-workspace-id: $ANTHROPIC_AWS_WORKSPACE_ID" \
    -d '{
          "determination": "no_violation"
        }'
```

`$AWS_REGION` appears in both the host and the signing string. `$CASE_ID` is the `rvc_...` ID of the compliance review case, the record of the flagged messages. Yusuf's response closes that case for good.